**How to start a site with Website Generator by B12**

These steps follow the listing for Website Generator by B12, a plugin in the Claude marketplace on claude.com that is powered by B12.

1. Add the plugin. Its marketplace page has an "Add to Claude" link, which opens in a new tab.
2. Choose a name. B12 asks for a name for your project or business as one of the two starting inputs.
3. Describe what you want built. The listing gives goals and structure as examples of what that description can include.

As an illustration, a bakery owner might supply the name "Hilltop Bakery" and a description saying the goal is to show the weekly bread menu and opening hours, with a home page, a menu page and a page for directions. A person with a web app in mind would describe the app's purpose and its parts in the same way, since B12 says the plugin handles web apps as well as websites.

From those two inputs, B12's listing says the Website Generator MCP uses AI to produce a site or app in seconds, one it describes as "professional, engaging, and user-friendly." The listing's headline describes the work as generating, designing, writing code and creating copy for the website, completed in minutes. The single tool that the listing names is `generate_website`.

The listing gives hello@b12.io as the contact address for B12.